`disableSideloadFlags` and `prependPlugins` anchor two permissive policies for Claude Code mods, the plugins that run code inside Claude Code. For any mod from marketplaces you approve outside claude.ai, set `disableSideloadFlags` to `true`, set a marketplace allowlist without `skills-dir`, and stop plugins synced from claude.ai. For any mod, with your own mod checking the others, install your mod and list it with `sec-default@builtin`, the built-in guard, in `prependPlugins` in managed settings. This excerpt does so for a mod named `acme-guard@acme-tools`:

```json
{
  "prependPlugins": ["acme-guard@acme-tools", "sec-default@builtin"]
}
```